**`group:write:admin` and `group:master`**

`group:write:admin` and `group:master` are classic Zoom OAuth scopes with identical lists of 21 APIs in the Zoom plugin's classic scopes reference (`anthropics/knowledge-work-plugins`). Both include the eight read APIs of `group:read:admin`. They add creating, updating and deleting groups; adding, updating and deleting members; adding and deleting group admins; updating group settings, locked settings and webinar registration settings; and uploading and deleting Virtual Background files. The scopes differ in target, since `group:master` is described as "View and manage sub account's groups".